Claude can learn about a failing test before the whole suite is done. An application on the Claude Messages API adds another `tool_result` for the earlier call to its next `user` message and leaves the call open:

```json
{"type": "tool_result", "tool_use_id": "toolu_01", "content": "Job 12: 120 of 228 tests done so far. FAILED test_login", "status": "running"}
```

Because `status` is still `"running"`, the block delivers output without ending the call. Async tools, the feature for answering slow calls at once and sending results later, name this late result a progress update.